**When the Zoom Contact Center UI fails to open**

A Zoom Contact Center UI that never opens has two causes to check. One is a credential: an invalid `entryId` or `apiKey`. The other is a missing init/listener sequence, where the expected order is to initialize the SDK context early and register listeners before taking actions. This diagnosis is given by the Fast Decision Tree in the Zoom plugin's Contact Center Web preflight runbook, found in Anthropic's knowledge-work-plugins GitHub repository.